Building an image and pushing it to a registry felt like too much ceremony for a throwaway test. The developer of an aquarium-shop water-testing log only wants some tiny tool server running so he can see Claude reach a private machine.

The quickstart for MCP tunnels on Claude Platform, in research preview with access by request, includes such a server and needs no custom image. Its `hello-mcp` service starts from `python:3.13-slim`, installs the Python `mcp` package when the container starts, and runs a script mounted read-only from the host into `/app`:

```yaml
hello-mcp:
  image: python:3.13-slim
  working_dir: /app
  volumes:
    - ./hello_server.py:/app/hello_server.py:ro
  command: sh -c "pip install --quiet mcp && python hello_server.py"
  restart: unless-stopped
```

He writes `hello_server.py` next to `docker-compose.yaml`. The script defines one tool, `hello`, and serves it on port 9000.